A backend taking live media from a Zoom webinar through Realtime Media Streams (RTMS) identifies the webinar by `meeting_uuid`, which is also the payload ID for meetings. The app type is likewise a General App. What differs from meetings, according to the partner-built Zoom plugin's `zoom-rtms` skill, is the pair of webhook events: webinars start with `webinar.rtms_started` and end with `webinar.rtms_stopped`.